Regulated enterprises and owners of critical systems have to organize a good deal of work before a code modernization with Claude Code can start. Two authors at Anthropic, Jonah Ezekiel and Lexie Tonelli, wrote about that work in Notes from the Field, the series where the company's forward deployed engineers pass on best practices inspired by real customer deployments. Their piece is dated September 23, 2026, and is titled "How to prepare for AI-driven code modernization projects."